A proof point that works does more to de-risk the next approval than one more security review, which is why admins should return to their Claude connector choices and governance posture once usage evidence exists. Success measures deserve similar care: alongside productivity figures, teams should track outcomes such as net new work completed and qualitative feedback on use cases. Skipping these steps leads to two pitfalls in Claude Academy's rollout playbook: treating configuration as permanent, and relying only on login counts or time saved.